One question rules a Claude workspace out of Anthropic's beta Zero Data Retention offering for its most capable models: does Anthropic store copies of the workspace's prompts and responses? If the workspace uses Anthropic-managed storage, the answer is yes, since Anthropic keeps them there in encrypted form. Such a workspace falls outside Enterprise Frontier Safeguards (EFS), an offering under which Anthropic doesn't retain that content and Sealed Safety Data is written to storage the customer owns.